# Search guide: auditing a multi-language repository for tool permissions

An audit of Claude Managed Agents (beta) code has to search for several spellings, because the SDKs name the same fields differently. Permission policies, which control which tool calls can run, are set in the agent's `tools` array when the agent is created.

| Purpose | Python | Java, PHP | C# | Go |
| --- | --- | --- | --- | --- |
| Tool array | `tools` | `tools` | `Tools` | `Tools` |
| Toolset-wide policy | `default_config.permission_policy` | `defaultConfig.permissionPolicy` | `DefaultConfig.PermissionPolicy` | `DefaultConfig.PermissionPolicy` |
| Link to server | `mcp_server_name` | `mcpServerName` | `McpServerName` | `MCPServerName` |
| Server array | `mcp_servers` | `mcpServers` | `McpServers` | `MCPServers` |
| Server name | `name` | `name` | `Name` | `Name` |

A typical hit in Python looks like this:

```python
agent = client.beta.agents.create(
    name="Dev Assistant",
    model="claude-opus-5-6",
    mcp_servers=[
        {"type": "url", "name": "github", "url": "https://mcp.example.com/github"},
    ],
    tools=[
        {"type": "agent_toolset_20260401"},
        {
            "type": "mcp_toolset",
            "mcp_server_name": "github",
            "default_config": {
                "permission_policy": {"type": "always_allow"},
            },
        },
    ],
)
```

Ask three questions of it. Does the link field equal the name of a listed server? Here both read `"github"`, as required. Is the server trusted? Its tools run without confirmation, which is appropriate only for a trusted MCP server. Is any toolset missing a policy? The first entry is, and a search for policy fields would skip it. Omitting the optional `default_config` enables the agent toolset under `always_allow`, so those calls run unchecked. On Amazon Bedrock that entry gets `auto`, or `always_ask` where `auto` isn't available.